The Claude Cookbook's streamed extended thinking example sent a five-talk scheduling puzzle to Claude Sonnet 5.5 through the Anthropic Python SDK, with thinking `"display": "summarized"` and effort `"xhigh"`. The output came in three stages. A thinking block streamed first and finished as a 777-character summary of the reasoning. The text block with the final answer streamed next. After that the message completed. The handler's status lines, with the streamed content left out, read:

```
--- Starting thinking block ---
[Completed thinking block, 777 characters]
--- Finished thinking block ---
--- Starting text block ---
--- Finished text block ---
--- Message complete ---
```